A man who sells bicycle accessories online has dozens of items listed and only a rough feeling for which ones earn their place. Before planning promotions, he wants to know what sells well and what sits on the shelf.

The content-strategy skill in Anthropic's Small Business plugin answers this from Shopify, which it treats as the best source for anything its sales brief says about specific products. It pulls revenue and units for each SKU, meaning each individually tracked stock item. Those two figures identify the top performers and the slow movers, and the skill calls that split "the spine of the brief." If his store runs on Shopify and is connected, the per-SKU pull shows which of his lights, locks and pumps lead and which lag, and the brief's recommendations are built around that picture.